**Is a Claude Code-style startup banner okay if my product has a different name?**

*I'm building a terminal client on Claude Managed Agents. I know I can't call it Claude Code, so it has its own name. As a nod to the original, I'd like the splash screen to show ASCII art that looks like Claude Code's. Branding rules only cover names, right?*

They cover visuals as well. For partners integrating Claude Managed Agents (a beta feature), Anthropic's branding guidelines disallow Claude Code-branded ASCII art and visual elements that mimic Claude Code. A different product name doesn't make the lookalike banner acceptable. Design a splash screen from your own brand instead. To credit Claude there, use an allowed text form: because your agent has a name already, "{YourAgentName} Powered by Claude" fits.